`WebSearch` does the first step of the work in Resume Generator, a Claude Agent SDK demo in the anthropics/claude-agent-sdk-demos repository. The demo uses it to research the professional background of the person it was asked about. Gathering details, generating the JavaScript file that builds the resume and executing that script are the steps that follow.